**Q: I assumed Claude's Code Review looks at every push, whoever makes it. But a commit just went unreviewed with the title "Code review skipped: PR Steward's own push". Is that a bug?**

It isn't a bug; it reflects a choice your organization made. When the **Claude Code Review** check run carries the title **Code review skipped: PR Steward's own push**, the push came from PR Steward, and your organization opted to skip Code Review on PR Steward's pushes. That is why this one wasn't reviewed.

You can still have the pull request reviewed. Comment `@claude review` at the start of a new top-level comment. The person who posts it needs write, maintain, or admin permission on the repository.